An inventory-reconciliation tool for a hardware store chain has a Cancel button that shows a spinner until the agent reports it has stopped. For most jobs the spinner clears, but on some it keeps turning.

The stuck jobs have workflow runs open. In Claude Managed Agents (beta), Cancel sends a `user.interrupt` event, and the interrupted turn normally ends with `session.status_idle`, the event meaning that the agent is waiting for input. An interrupt ends none of the open workflow runs, however. A run that is running can hold the session in `running`, so the idle event might not arrive.

For such sessions, the spinner shouldn't depend on `session.status_idle` alone. The `user.interrupt` event appears on the stream after the agent applies it, which shows that the interrupt landed. The interface also shouldn't tell staff that the open runs have ended.